Claude Platform on AWS and Amazon Bedrock are the AWS options where token counting covers all models for the Messages API. Token counting gives an input token estimate for a message before it is sent to Claude. The third AWS option, Amazon Bedrock (bedrock-runtime), supports it only for Claude Opus 4.6, Claude Opus 4.5, Claude Sonnet 4.6 and Claude Haiku 4.5. For any other model, a developer on AWS counts tokens on one of the first two platforms.